**`"updates"` yields summaries and keeps reasoning hidden**

`"updates"` is a value for the thinking `display` setting, available with the `thinking-display-updates-2026-08-18` beta on the Claude API.

```text
thinking: {"type": "adaptive", "display": "updates"}
```

With Claude Opus 5.6, it causes each progress-update `thinking` block, the block type used for updates longer than a sentence or two, to hold a summary of its update. It doesn't reveal how the model reasoned: the reasoning stays hidden.